A contractor who usually builds web apps has been asked to fix a bug in an IT admin tool for Office. She looks for a build step and a local server to start, and finds neither.

The tool is the claude-for-msft-365-install plugin in Anthropic's anthropics/financial-services GitHub repository, which configures the Claude Office add-in to call an organization's own cloud instead of Anthropic's API. It is admin command-line tooling, so there is nothing to build and no server to boot. Its surface is the terminal: `scripts/*.sh` on macOS and `scripts/*.ps1` on Windows.

To check her fix, she can follow the plugin's skill named `verify`, kept at `claude-for-msft-365-install/.claude/skills/verify/SKILL.md`. The skill verifies changes to the plugin's admin scripts and commands by driving them against an isolated fake `$HOME`, a stand-in home directory.